**Lookup guide: finding an attribute path in Terraform's effective spend limit rows**

This guide is for anyone writing expressions against `anthropic_beta_effective_spend_limits`, a data source in the Anthropic Terraform provider. Its rows sit in `items`, and each row has a `scope` block and a `source` block built from named nested objects called variants. Start from the value you need and follow the matching entry.

**You need a workspace identifier.** Go to the `workspace` variant. It holds one read-only string, `workspace_id`, described as the tagged ID of the workspace the spend limit applies to. The paths are `items.scope.workspace.workspace_id` and `items.source.workspace.workspace_id`.

**You need the RBAC group value.** Open the `rbac_group` variant, whose single read-only string is `rbac_group_id`.

**You need the seat tier.** The variant and its attribute share a name, so the read-only string `seat_tier` sits inside the variant `seat_tier`, as in `items.source.seat_tier.seat_tier`.

**You need the service.** Look under `organization_service`. Its lone read-only string is called `service`, without the `organization_` prefix, which gives `items.scope.organization_service.service`.

**You have a path for one block and want the other.** Swap the word `scope` for `source`, or the reverse, and leave the rest unchanged. This works because the nested schemas under `items.scope` and `items.source` mirror each other. Each variant exposes identical read-only attributes in both places, and a variant without attributes in one block is also without them in the other.